After wiring a moving company's quote assistant to Claude Platform on AWS, a Go developer repeats the pattern for a franchise on Microsoft Foundry. Out of habit, the new constructor call gets a context as its first argument.

The Foundry constructor in the Anthropic Go SDK has no such argument. The beta constructors `anthropicaws.NewClient(ctx, cfg)` and `googlecloud.NewClient(ctx, cfg)` take a context, whereas `foundry.NewClient(cfg)` takes only a `foundry.ClientConfig` value.

```go
import "github.com/anthropics/anthropic-sdk-go/v2/foundry"
```

The config carries a credential and a resource. The credential is `APIKey`, or `AzureADTokenProvider` when signing in through Microsoft Entra ID, and the resource goes in `Resource`. As an alternative to the config fields, the franchise's deployment can set the environment variables `ANTHROPIC_FOUNDRY_API_KEY` and `ANTHROPIC_FOUNDRY_RESOURCE`.